**Q: Are the verifiers in the Agent SDK Development Plugin only for brand-new projects? My Claude Agent SDK app has existed for a while.**

They are meant for existing applications too. The plugin's two verifier agents, `agent-sdk-verifier-py` for Python and `agent-sdk-verifier-ts` for TypeScript, are intended for three moments: after creating a new SDK project, after modifying an existing SDK application, and before deploying one. The matching agent runs automatically after `/new-sdk-app` creates a project, but you can also trigger it by asking:

```
"Verify my Python Agent SDK application"
"Verify my TypeScript Agent SDK application"
"Check if my SDK app follows best practices"
```

The first two requests name a language, while the third works for either verifier.